**List Bundles, targets and ID matching**

List Bundles returns the named sets of access whose attachments a full Claude Tag audit then traces. For each Bundle, list its targets and match them by prefix: an `slch_` ID points to a channel, while an `slws_` ID points to a workspace and that workspace's channels. The lists omit some access and some channels, so claude.ai needs a check too. This applies to the Claude Tag API, in beta for Claude Enterprise organizations only.